**Worked example: deal preparation at Workato, before and after MCP**

Workato, a software company that links AI agents to enterprise applications, connected Claude to its own internal systems using MCP servers, which give Claude access to business data. Anthropic's case study offers Workato's sales team as an example of what changed.

*The task.* A salesperson prepares a comprehensive customer synthesis that includes analysis, strategy, dashboards and demo videos.

*Before.* The synthesis took 3-4 hours. Research for each deal inquiry required 30 minutes of manual system checks.

*After.* The synthesis took 45 minutes, and the per-inquiry research happened in real time.

*Checking the figure.* The case study reports a 75% reduction. Taking the low end of the range, 3 hours is 180 minutes. Going from 180 to 45 removes 135 minutes, and 135 divided by 180 is 75%.

*The surrounding conditions.* Claude usage at Workato spiked after MCP servers for Gong, Salesforce and internal data systems were switched on. Employee adoption grew by more than 700%, a result the case study headlines as 7x. Separately, Workato's team observed that Claude, with no version specified, could generate and interpret structured outputs like summaries, mockups and diagrams, and it noted that other models can time out or lag on large projects.

*Related customer uses.* Sales and revenue operations teams at Workato's customers use Claude to prepare quotes and proposals, update CRM records and summarize account activity in real time. IT service management teams at customers deploy Claude-powered agents that handle service tickets and perform basic diagnostics before escalating to humans.